The `build-agent` skill in Anthropic's Small Business plugin has a capture guide, `reference/capture.md`, whose best case is an owner who has just walked through the task in the conversation. The guide then tells Claude to treat the transcript as the specification and not to start over with questions. Claude is to extract four things: the sequence (what happened, in order), the sources (every file, system or place data came from), the decisions (every point where a judgment was made) and the corrections (everywhere the owner said "no, actually").